A native ("public") application is the type of registration that terminal login needs in the identity provider of a self-hosted Claude Managed Agents server. It has no client secret, and its grant is the authorization code grant with PKCE. The administrator registers it with the redirect URI `http://127.0.0.1/callback`, although some providers, Microsoft Entra ID among them, need a different one. Developers then sign in through the provider with `cma-server-admin login`.